**Newbie question: are "thinking" and "extended thinking" just the same Claude feature?**

Extended thinking is one specific, older mode. It gives Claude a fixed token budget for reasoning, it is deprecated, and it belongs to earlier models.

Thinking is the general capability, where Claude works through a problem before answering. With adaptive thinking, the amount adjusts to the request: little or none for a one-fact question, a lot for a tricky bug. A Messages API request to Claude Opus 5.6 (`claude-opus-5-6`) asks for it like this in Python:

```python
thinking={"type": "adaptive"}
```

To influence the amount in a new project, adjust effort, which changes how readily and how deeply Claude thinks, in place of the deprecated fixed budget.